A service that runs on both Sonnet 5.6 and Sonnet 5.5 and wants one shared fallback name has a single candidate, `claude-sonnet-5`. The reason is a per-model restriction: `claude-sonnet-5-6` may fall back to `claude-sonnet-5-5` or `claude-sonnet-5`, while `claude-sonnet-5-5` may fall back to `claude-sonnet-5` alone.

```csharp
Model = "claude-sonnet-5-6",
Betas = ["server-side-fallback-2026-07-01"],
Fallbacks = new([new("claude-sonnet-5")]),
```

These properties belong to a beta messages call in the Anthropic C# SDK. The restriction governs the array form of server-side refusal fallbacks, whose documented platforms are limited to the Claude API and Claude Models on Google Cloud (Anthropic managed).